# Questions a new team member asks about self-hosted Claude Managed Agents

**How does a team get access?**
It contacts its Anthropic account team and asks. If you belong to a Claude Console organization that has already been granted access, sign in to the Claude Console and switch to that organization.

**Do I have to learn a new API?**
No. A server that your team runs exposes the same API as Anthropic's hosted Managed Agents service, and the official SDK, cURL and the `ant` CLI all work against it. There are two differences. Requests go to your server's address as the base URL, and they authenticate with your server API key where a Claude API key would otherwise go.

**Where do the address and the key go?**
The SDK and `ant` take them from two environment variables: `ANTHROPIC_BASE_URL` for the address and `ANTHROPIC_API_KEY` for the key. Once both are set, any `ant` command in that terminal, for example `ant beta:agents list`, reaches your server.

**Can I set them in my everyday terminal?**
Keep a separate terminal for the server. Claude Code and `docker compose` read the same variables, so neither should run there.

**What do I need before I can start a session?**
You need two IDs, one for an agent and one for an environment. The agent's built-in tools run on a worker that serves the environment.

**Which environment should I look for?**
That depends on how the server was deployed. The quickstart stack creates `compose-sandbox`, and the Helm charts create `default`. If your team runs its own workers, use the ID that the admin CLI printed during that setup. To see every environment's name next to its ID, run:

```bash
ant beta:environments list
```